A junior associate at a healthcare investment firm keeps two windows open, one with a company's 10-K (its annual SEC filing) and one with its 10-Q (the quarterly filing). He scrolls back and forth hoping to notice where the story changes, and after two hundred pages he no longer trusts his eyes.

Claude Opus 5.5 catches places where one uploaded document contradicts another. It can spot a risk factor in the 10-K that doesn't match the revenue assumptions in the 10-Q, or an undisclosed regulatory requirement that changes the timeline. The associate uploads both filings with the rest of the set and asks directly:

```
Flag anything in the filings that contradicts management's guidance or earnings narrative.
```

Any flagged claim that changes his valuation should be traced back to the filings before he relies on it.